Marta builds a desktop tutoring app that embeds Zoom meetings, and she wants a single C++ object that watches connection health. The Zoom plugin for Claude, found at `partner-built/zoom-plugin` in the `anthropics/knowledge-work-plugins` repository, has a Windows Meeting SDK service-quality guide with a complete example class for this, `QualityMonitor`. It inherits from `IMeetingServiceEvent`, the interface that carries meeting callbacks, and its constructor takes an `IMeetingService*` and keeps it as `m_meetingService` so it can query quality later.

```cpp
class QualityMonitor : public IMeetingServiceEvent {
public:
    QualityMonitor(IMeetingService* meetingService) 
        : m_meetingService(meetingService) {}
private:
    IMeetingService* m_meetingService;
    // ... implement other required IMeetingServiceEvent methods
};
```

The closing comment marks work left for Marta. The example overrides only `onUserNetworkStatusChanged`, so she must write the other required `IMeetingServiceEvent` methods herself.